**A link printed by `bash` cannot be fetched**

An agent in Claude Managed Agents finds a link in `bash` output and tries to open it, but the call fails. Links seen only through `read`, an MCP tool, an attached document, the system prompt, or Claude's own output fail the same way. This limit on `web_fetch` dates from October 7, 2026 and reduces data exfiltration risk. URLs from user message text, `web_search` results, or previously fetched pages qualify, so putting the link in the text of a `user.message` event solves it. The error result the agent received is `url_not_in_prior_context`.